At the top of each hour, a chess-coaching platform wakes a separate agent for every club, and some of their first calls to the lessons MCP server fail. A minute later the same calls go through.

These agents use workload authorization grants in Claude Managed Agents (beta, available by request). To get an access token, Anthropic signs a grant, a short-lived JWT naming the agent and your organization. Anthropic limits how many grants it signs for an organization each minute. Past that limit, calls that need a new token fail until the next minute.

Each agent gets its own token for each credential, so many different agents that need a new token together mean many grants. Sessions of one agent share a token for a credential. Spread the agents' start times across several minutes, and send a failed session another message once the next minute begins.